The page claude.ai/move-claude-science is where users of Anthropic's Claude Science desktop app add their earlier work to Claude. It has to be visited from the same computer or server that was used to access the app, and the user follows its steps to select which work to add. On Team and Enterprise plans, an admin may need to set this up first. Adding work uploads a copy to the Claude account and leaves the originals where they are, so the move remains possible even after access to the app ends.